**Worked example: an admin session with the `ant` CLI, start to finish**

Priya holds the admin role in her team's Claude Console organization and wants an access token with the `org:admin` scope so that she can invite new members. She opens a shell reserved for administration, since the commands ahead alter environment variables.

First she lists her CLI profiles:

```bash
ant profile list
```

The asterisk sits beside `default`, which marks it as the active profile. She writes that name down for later.

Next she clears the API key variable, signs in under a separate profile named `admin`, and exports the token:

```bash
unset ANTHROPIC_API_KEY

ant auth login --profile admin --admin
export ANTHROPIC_AUTH_TOKEN=$(ant auth print-credentials \
  --profile admin --access-token)
```

The `unset` line matters because the SDK and the CLI prefer `ANTHROPIC_API_KEY` whenever it is set, and would ignore the token. With the key gone and the token exported, every call that the SDK or `ant` makes from this shell carries the token, no matter which profile happens to be active.

One side effect reaches beyond this window. The login made `admin` the CLI's active profile, and her other shells share that setting. An `ant` command in another terminal tab can therefore run with admin rights until she switches back.

When the invites are sent, she restores the profile she noted:

```bash
ant profile activate default
```

Finally she closes the administration shell. The `unset` and `export` commands only ever affected that shell, so closing it reverses them. Had she wanted to keep the window, she would have unset `ANTHROPIC_AUTH_TOKEN` and set `ANTHROPIC_API_KEY` again, as she normally uses that key.